`client.files.download()` is the Python Files API method that retrieves a file from a Claude Managed Agents session (beta). It takes a file ID, which comes from the list of files scoped to the session. The returned content object has a `write_to_file` method that saves the file locally.

```python
files = client.beta.files.list(
    scope_id="sesn_abc123",
    betas=["managed-agents-2026-04-01"],
)
content = client.files.download(files.data[0].id)
content.write_to_file("output.txt")
```